An onboarding coordinator tracks how long new staff wait for answers. A simple question becomes a ticket, the ticket sits for days, and the newcomer stays stuck in the meantime. She wants to know what a company saw after giving employees an assistant connected to internal documents.

Anthropic reports results from Ask Claude, its internal knowledge assistant linked to all company documentation sources. Questions that once meant submitting a ticket and waiting days for a resolution now get answered in minutes, according to Anthropic. The company also says time to productivity for new hires improved significantly. Because they can reach institutional knowledge instantly, employees can now become effective contributors within their first week.